After switching a logistics dashboard from Claude Haiku 4.5 to the newer small model, a developer named Wen notices that the status panel sometimes shows nothing useful. His code takes the first piece of each response and displays it as the answer, and that first piece is no longer always the answer.

On Claude Haiku 5.5, adaptive thinking is on by default, so a response can begin with thinking blocks, parts of the response that hold the model's thinking and come ahead of the reply. Anthropic lists this among the changes that can break code written for Claude Haiku 4.5.

Wen updates his parsing so that it allows for thinking blocks at the start of a response and does not assume the first block is the reply. Adaptive thinking on Claude Haiku 5.5 works with the `effort` parameter.